**An address with no matching workspace member**

When Claude presents an assertion for `alex@example.com` and the customer's workspace has no member with that address, a connector's authorization server has two options. It can reject the request, or it can create the user, provided that the workspace has verified `example.com` with the service. Without that domain verification, rejection is the only choice. The address belongs to the Claude account of someone who is currently in the Claude organization behind the issuer. This handling applies to Claude-issued identity assertions in Enterprise Managed Auth, which Claude Team and Enterprise plans include.